**Path or ID: which one do I need when writing to a Managed Agents memory?**

That depends on the kind of write. In the Claude Managed Agents memory store API (beta, header `agent-memory-2026-07-22`), a memory is a text document inside a store, and the two write operations point at it differently.

- **CreateMemory** targets a `path`. You send `POST /v1/memory_stores/{memory_store_id}/memories` and name the path where the new document goes.
- **UpdateMemory** targets an existing memory by its ID, which starts with `mem_`. You send `POST /v1/memory_stores/{memory_store_id}/memories/{memory_id}`.

An update can include a `path` as well, but there it is the new name in a rename, and the ID still selects the document. Creating at a path that is already occupied returns `409` `memory_path_conflict_error` and does not act as an update.